**Finding the renamed skill classes after upgrading the PHP SDK**

The beta Messages class that refers to a skill in a container, with `skillID`, `type` and `version`, was called `Anthropic\Beta\Messages\BetaSkill` until 2026-08-31. From Anthropic PHP SDK 0.45.0 onward its name is `BetaContainerSkill`. Code that handled `SkillNewResponse`, `SkillGetResponse` or `SkillListResponse` from the beta Skills service's `create()`, `retrieve()` and `list()` now works with one Skill class, `Anthropic\Beta\Skills\BetaSkill`.

```php
// Before 0.45.0: BetaSkill (Messages)  -> now BetaContainerSkill
// Before 0.45.0: SkillGetResponse      -> now Anthropic\Beta\Skills\BetaSkill
```